Kwame keeps a spreadsheet of retired automation identities and types in each name and date by hand. He would prefer to fill the rows from the API's reply.

The Claude API's Archive Service Account endpoint (`POST /v1/organizations/service_accounts/{service_account_id}/archive`, called with an `org:admin`-scoped OAuth access token) returns a `ServiceAccount` object describing the non-human identity. The example HTTP 200 response has eleven fields:

```json
{
  "id": "svac_01SDCCSbTxrXDpWc1phhtcfK",
  "archived_at": "2019-12-27T18:11:19.117Z",
  "archived_by_actor_id": "archived_by_actor_id",
  "created_at": "2024-10-30T23:58:27.427722Z",
  "created_by_actor_id": "created_by_actor_id",
  "description": "description",
  "name": "ci-deploy-bot",
  "organization_role": "admin",
  "type": "service_account",
  "updated_at": "2024-10-30T23:58:27.427722Z",
  "updated_by_actor_id": "updated_by_actor_id"
}
```

Kwame can map `id`, `name` and `archived_at` to his existing columns and add `archived_by_actor_id`, `organization_role` and `description` beside them. Creation and update each have a timestamp and an actor ID field, and `type` reads `service_account`. Archiving the same account again returns the original `archived_at`.